When a legal entity makes a Contribution to Anthropic, it counts as one Contributor together with every entity that controls it, that it controls, or that shares common control with it. The party entering the agreement is either the copyright owner or a legal entity the owner has authorized. Both points make up the definition of "You" in version 2.2 of the Individual Contributor License Agreement for Claude for Financial Advisors.